Someone reviewing a flagged line at month end sees which account or caption it is, its current, prior and budget values, how far it differs from the prior period and from budget (each difference, marked Δ, in amount and in %), and a Driver that explains the movement. That layout of Line, Current / Prior / Budget, Δ vs prior, Δ vs budget and Driver is the commentary table defined by Anthropic's variance-commentary skill in the GitHub repository anthropics/financial-services.